**32, 1,000 and 5,000: Claude Tag Bundle repository caps**

Thirty-two is the most GitHub organizations and personal accounts in which a Bundle can hold access when an update adds an entry. Within one of them, the caps are 5,000 individually named write-access repositories and 5,000 read-only repositories. Those counts include access that reads don't list, such as personal accounts' repositories. A list being added to may hold 1,000 distinct entries, with `owner/*` as a single entry. Updates that add nothing skip these caps. Going over produces `400` with `repository_limit_exceeded` from the Claude Tag API, a beta for Claude Enterprise organizations only.